**Finding files the assistant produced in a chat**

When the assistant builds a spreadsheet, slide deck or PDF by using a tool, Anthropic's Compliance API keeps that output separate from what the user uploaded. User uploads appear in a message's `files` list. The assistant's tool-made, downloadable files have their own list and their own download route:

```
GET /v1/compliance/apps/chats/generated-files/{claude_gen_file_id}/content
```

The value for `claude_gen_file_id` comes from that list, which the Get chat messages endpoint (`GET /v1/compliance/apps/chats/{claude_chat_id}/messages`) returns on each message as `generated_files`.